**Q: Could someone walk me through this string? It showed up next to `MISMATCH` when I diffed my Claude API captures, and I don't know how far to trust it.**

```text
kind=system_changed; pattern=system_rerendered; sections=system; changed_validated=system.0
```

That is the verdict `prefix_diff.py` attaches to a mismatched pair of consecutive requests. It has four fields, `kind`, `pattern`, `sections` and `changed_validated`, written in the vocabulary the Claude API uses for preserved thinking (the check on replayed `thinking` blocks in models such as Claude Fable 5.1). This one says the `system` prompt differs between the two requests, with a re-rendered prompt as the suspected pattern. Read `pattern` as the script's guess. Whenever the API's own header reports something different for that conversation, go with the header.